**Which redirect URI does Claude Code's gateway sign-in use? Entra vs. Okta?**

The redirect address is where your identity provider returns developers once they have signed in. For company-account sign-in to an LLM gateway (Claude Code v2.1.347 or later), it depends on the provider.

On Microsoft Entra ID, add this under **Mobile and desktop applications**:

```
http://127.0.0.1/gateway-sign-in/callback
```

Should the portal reject it, put it in the app manifest as a redirect URI for a public client.

Okta, like any provider that insists on an exact port, needs the port in the address. Pick one, for example `53180`, and register:

```
http://127.0.0.1:53180/gateway-sign-in/callback
```

The path, `/gateway-sign-in/callback`, is the same in both cases.